**Q: I saw an error about a "network-shaped" path in Claude Code. Do I need to fix something?**

Usually not. The error comes from Claude Code's worktree-isolation guard, which keeps operations out of the main checkout. It appears when Claude uses a UNC share or `/net` automount path while the checkout is on a local disk. For a write, the message begins:

```text
This write was blocked because the path is network-shaped (a UNC share or /net automount spelling) while this session's checkout is local. Isolating cannot unblock it.
```

A blocked command gives the same cause for its working directory and ends with `re-run the command from its local, plainly-spelled path`. In most cases Claude retries with the local spelling that the message asks for, without any action from you.